After unplugging an Amazon S3 bucket from a newsroom's headline-testing workspace, a developer reads the settings back and finds the bucket still named in one place. With Enterprise Frontier Safeguards (EFS, in beta) on Claude Platform, a workspace's `inference_data_privacy` object can reference customer-owned storage in two fields: `safeguards_storage` and `transcripts_storage`. A detach means setting each field that names the bucket to type `internal`, and a single Admin API request can carry both. In Python:

```python
client = anthropic.Anthropic()

client.beta.organization.workspaces.update(
    "wrkspc_01JwQvzr7rXLA5AGx3HKfFUJ",
    inference_data_privacy={
        "safeguards_storage": {"type": "internal"},
        "transcripts_storage": {"type": "internal"},
        "human_review": {"type": "enabled"},
    },
    betas=["efs-2026-10-01"],
)
```

The `human_review` entry turns Anthropic Human Review back on, since Anthropic might refuse a detach that leaves it off. Setting `safeguards_storage` to `internal` also takes the workspace off EFS. A detach is like an attach in its timing: it doesn't take effect right away.